**Q: A colleague said to check the Transcripts tab in the `report.html` from `/claude-api build-eval`, but mine just has rows with links. Is it broken?**

Probably not; the report comes in two forms. The full viewer has the Transcripts tab, where clicking into a case shows the whole exchange (system prompt, every tool call and result, and the model's response) alongside the grade and the judge's reasoning. The lite report instead links each per-case row to its trace file, the saved record of that case's exchange. Your description matches the lite report, so open two or three of the linked trace files and read the exchanges there before approving the grading.